# What version 0.1.0 of the Anthropic C# SDK contained

Version 0.1.0 of the Anthropic C# SDK, released on 2025-10-27, combined support for Claude API features with improvements to the C# client itself.

On the model side, the release added `claude-opus-4-1-20250805` and Claude Sonnet 4.5, the latter together with context management features. Agent Skills support came in the same version, and older deprecated models were removed.

Three tools gained support: the text editor tool `text_editor_20250728`, the web fetch tool `web_fetch_20250910`, and the code execution tool `code-execution-2025-08-26`. The release also covered two kinds of content, Search Result Content Blocks and Documents in tool results.

Two additions differed in release status. Cache Control with a 1-hour TTL (time to live, the period for which a cached entry lasts) was made generally available. By contrast, `context-1m-2025-08-07` was added as a beta.

The client changes concerned how C# code works with the SDK. Streaming methods were added, and paginated endpoints, which return results a page at a time, received basic support. Several changes dealt with unions, which are types whose value is one of several variants: the SDK gained switch and match helpers for them, as well as implicit union casts. Enums received implicit conversions. Callers were also allowed to leave out the params object entirely, on the condition that all of its parameters are optional.